**Two companies: one appears on Anthropic's ZDR list, the other meets criteria Anthropic approved for us. Does the contract requirement differ between them?**

It's the same for both. On the Claude models that the eligibility check covers, a platform's customer (an "end customer") can qualify for zero data retention (ZDR) by either route: appearing on Anthropic's eligibility list, or meeting criteria that Anthropic approved in writing. Whichever route applies, the company also needs a direct agreement with you. A list entry without that agreement doesn't make it eligible, and neither does passing the approved criteria.

So check each of your two companies for a direct agreement. If one lacks it, don't start serving it with ZDR. The same prohibition holds for any end customer that qualifies by neither route.